**A tool entry in an MCP `tools/list` response**

Each item in the `tools` array of a Model Context Protocol (MCP) `tools/list` response describes one tool. The example in specification version 2026-07-28 has a `name`, a `title`, a `description`, an `inputSchema` and an `icons` array whose items carry `src`, `mimeType` and `sizes`:

```json
{
  "name": "get_weather",
  "title": "Weather Information Provider",
  "description": "Get current weather information for a location",
  "inputSchema": {
    "type": "object",
    "properties": {
      "location": {
        "type": "string",
        "description": "City name or zip code"
      }
    },
    "required": ["location"]
  },
  "icons": [
    {
      "src": "https://example.com/weather-icon.png",
      "mimeType": "image/png",
      "sizes": ["48x48"]
    }
  ]
}
```